**`next_page`, `has_more` and `page` in List RBAC Roles**

`next_page` is the opaque cursor returned by the Claude API endpoint List RBAC Roles (`GET /v1/organizations/rbac_roles`, Claude Enterprise organizations only). Its value is a string or null. Passing it as the optional `page` query parameter on the following request fetches the next page of roles. Alongside it, the boolean `has_more` reports whether results exist beyond the current page.

```bash
curl "https://api.anthropic.com/v1/organizations/rbac_roles?page=eyJjdXJzb3IiOiAicmJhY19yb2xlXzAxIn0" \
    -H 'anthropic-version: 2026-10-21' \
    -H "Authorization: Bearer $ANTHROPIC_API_KEY"
```